**Which domains a locally developed Zoom App allows**

Two hostnames can be needed when a Zoom App runs locally behind ngrok. The first is the tunnel's host, `xxxxx.ngrok.io`, entered with no `https://` in front. The second, `appssdk.zoom.us`, applies only when the app is using the CDN. The Debugging Guide in the Zoom plugin for Claude places both entries in the app's Domain Allow List in Zoom Marketplace.